Between meetings, Hannah, a marketing coordinator, asks Claude in Slack to draft a product announcement. Claude comes back with a question about which audience to write for. She has thirty seconds, and typing out a reply is the step where she tends to let a thread go cold.

Claude Tag, the way her team uses Claude in Slack, can shorten that exchange. The Claude Code 2.1.359 release, dated January 5, 2027, added answer buttons to some of Claude's questions in Slack. Hannah picks the answer that matches what she wants. If none fits, she chooses Other, and Claude asks what she'd like instead. The buttons were added to some questions rather than all of them, so she will still see questions from Claude that come without buttons.